Anthropic-hosted cloud sessions in Claude Code reach a GitHub Enterprise Server instance in a particular way, and the connection test for GHES (supported on Team and Enterprise plans) includes a check that connects in that same way. Result messages call this check the second test. A passing first test therefore isn't always the whole result: you may also be told that the second test failed or that it could not run, and each of those outcomes has its own fix.